**Q: So Claude Code's auto mode lets through 7% of dangerous actions in everyday use?**

No, and Anthropic explicitly warns against that reading. The 7% figure comes from red-teaming by Apollo Research: across both the attack set Apollo shared with Anthropic and the set it held out, the auto mode classifier's miss rate fell from 12% to 7% after hardening. Those attacks were synthetic and adversarial by design, built to find where the classifier fails. Anthropic describes them as more malicious than anything Claude would do unprompted. The 7% is measured against that attack set, and Anthropic says it should not be taken as the miss rate on real traffic.